The `source_type` field records how a group was created. It is a string on every group object returned by List Compliance Groups, the Claude API endpoint at `GET /v1/compliance/groups`, and it takes one of two values: `direct` or `scim`. In the example response, the group named "Engineering Team" has `"source_type": "scim"`.